Output that a stub prints to stderr is swallowed when testing the claude-agent-sdk-python build scripts, since `run_command()` captures what the child process emits. The stubs therefore have to append to a log file named by `$MARKER`. The stub `bash` does nothing else:

```bash
#!/bin/bash
{ echo "[stub bash] argc=$#"; for a in "$@"; do echo "    <$a>"; done; } >> "$MARKER"
```

The stub `curl` also logs its arguments, then writes `CURL_BODY` or a default script to its `-o` file and exits with `CURL_EXIT` (0 by default). Both stubs belong to the harness in the repository's verify skill.